A sales manager at a Nagoya technology distributor is preparing an internal memo and wants to know how Anthropic's leadership in Japan explained the decision to sell through local firms.

Hidetoshi Tojo, Anthropic's Executive Officer and Head of Japan, commented when the reseller program for the Claude Partner Network was announced. "Companies in Japan have long grown alongside local partners they trust," he said. "With this reseller program, our partners can bring Claude to customers in their own language and currency, through the contracts they already have."

His explanation rests on established trust between Japanese companies and their local partners, and it names three practical points: language, currency and existing contracts. Tojo added that Anthropic looked forward to working with partners to help more organizations in Japan put Claude to work safely.